**Q: Where can I see how much each person has spent on Claude usage credits? Trying to figure out who's on the wrong seat.**

Look at the Spend limits by user section, where Owners and Primary Owners of Team and seat-based Enterprise plans manage individual monthly limits. It includes a column labeled MTD Spend, which lets you follow members' usage patterns and optimize seat assignments.

Usage credits are what members on Standard and Premium seats consume once they pass their seat's included usage limit in Claude, Claude Cowork or Claude Code. From the same list, you can adjust a member's limit by clicking "..." next to their name and then "Edit limit".